A contract reviewer on Anthropic's legal team who wants to know whether some wording meets the company's standard can pose the question in the document itself and receive an answer immediately. This is possible because the team set up Claude to operate within Google Docs, where it leaves suggested edits as comments in real time during contract redlining.